**Uploads fail while lookups work**

A sheet-music marketplace's cataloging agent searches a licensing vendor without trouble, but every upload is refused. A request capture from the vendor shows a stand-in string where the API key belongs.

That string is the opaque placeholder that Claude Managed Agents (beta) keeps in the sandbox for an `environment_variable` vault credential. When it reaches a third party unchanged, there are two causes to check.

First, the destination host may not be covered by `allowed_hosts` in the credential's `networking`, which is worth checking if uploads use a different hostname from searches. Second, that part of the request may be disabled in `injection_location`, whose booleans are `header` and `body`. An upload that carries the key in its body needs `body` enabled. A placeholder in a disabled location is neither substituted nor stripped, so the request goes out with the literal string in place.